# Dreams in the Anthropic Go SDK

The Anthropic Go SDK (anthropic-sdk-go) exposes dreams as a beta resource under `client.Beta.Dreams`. The API serves them from `/v1/dreams`, the SDK represents one dream as `anthropic.BetaDream`, and a string `dreamID` identifies it. The service has five methods: `New`, `Get`, `List`, `Archive` and `Cancel`.

Creation goes through `client.Beta.Dreams.New`. It takes a context and an `anthropic.BetaDreamNewParams` value, sends POST /v1/dreams, and returns `(*anthropic.BetaDream, error)`.

Two methods read dreams. `Get` takes a dream ID and `anthropic.BetaDreamGetParams`, calls GET /v1/dreams/{dream_id}, and yields a single `*anthropic.BetaDream`. `List` needs no ID. It accepts `anthropic.BetaDreamListParams`, calls GET /v1/dreams, and returns `*pagination.PageCursor[anthropic.BetaDream]`.

The remaining two methods act on an existing dream, and each is a POST to a sub-path. `Cancel` uses POST /v1/dreams/{dream_id}/cancel with `anthropic.BetaDreamCancelParams`, while `Archive` uses POST /v1/dreams/{dream_id}/archive with `anthropic.BetaDreamArchiveParams`. Each hands back `*anthropic.BetaDream`.

In the calls below, `client` is an SDK client and each params variable holds the type named in its comment.

```go
created, err := client.Beta.Dreams.New(ctx, newParams)                // anthropic.BetaDreamNewParams
one, err := client.Beta.Dreams.Get(ctx, dreamID, getParams)           // anthropic.BetaDreamGetParams
page, err := client.Beta.Dreams.List(ctx, listParams)                 // anthropic.BetaDreamListParams
stopped, err := client.Beta.Dreams.Cancel(ctx, dreamID, cancelParams) // anthropic.BetaDreamCancelParams
old, err := client.Beta.Dreams.Archive(ctx, dreamID, archiveParams)   // anthropic.BetaDreamArchiveParams
```

The Dreams service offers neither a `Delete` nor an `Update` method, so Go code that calls `client.Beta.Dreams.Delete` or `client.Beta.Dreams.Update` refers to something that does not exist.